Why would an undo leave two files behind? Wei Ling, who maintains a design system, asks this after `/rewind` in Claude Code reports `Restored the code, but skipped 2 files`.

A `/rewind` code restore skips a tracked path, leaving it untouched instead of writing or deleting through it, for any of these reasons:

* The path is, or became, a link or other non-regular file.
* Its directory changed since the checkpoint.
* It is on another computer and the session was resumed.
* It is behind a link in a folder that sandboxed commands can write.
* Its backup could not be safely read.
* A file could not be backed up, in which case files created since may be kept too.

Wei Ling compares each skipped path with that list. If one goes through a link she created, she asks Claude to reverse its edits or edits the file herself.